Claude plan usage limits come in up to three kinds. Each plan has a weekly limit. Every account except a verified Ultra account also has a session limit that covers five hours. On top of these, some plans carry an additional weekly limit that applies specifically to Fable. Claude displays a usage warning when a user approaches any of the limits that belong to their plan.